# Troubleshooting: a plugin in a repository's `.claude/skills/` doesn't load in Claude Code

**Symptom:** a plugin folder is committed under the project's `.claude/skills/`, but its components are missing or appear to come from another copy. Check these four causes.

**You started in a subdirectory.** Running `claude` from `packages/web/` leaves a plugin at the repository root unloaded. Claude Code takes plugins from the `.claude/skills/` of the session's primary working directory and doesn't search upward, although it does search parent directories for plain skills and commands. Relaunch from the root. On v2.1.246 or later, `/cd` can move the running session there.

**The session came from the desktop app and runs in a worktree.** The plugin may be loading from the main checkout's `.claude/skills/` instead of the worktree's, so compare the two copies.

**The folder isn't trusted.** Repository plugins arrive from the repository and not from you, so they wait for the trust check that project allow rules in `.claude/settings.json` also need. Accept the workspace trust dialog for this folder. Having trusted a parent folder, or using `-p`, is not sufficient.

**Your organization's managed settings block it.** This cause is silent: `/plugin` and `claude plugin list` display neither the plugin nor an error. The `/<name>:<skill>` commands, agents, hooks, and MCP servers are all absent. One clue is that `/<name>` may still work and appear under **Skills** on the `/plugin` **Installed** tab, because a `SKILL.md` at the folder's root loads as a plain skill unless skills are among the locked kinds of customization.

To check, run `/status` in the session and read the `Setting sources` line. When it includes `Enterprise managed settings`, ask your administrator whether `strictPluginOnlyCustomization`, `strictKnownMarketplaces`, or `blockedMarketplaces` applies to you.